The write gate in `single_loop/`, the single-loop version of the anthropics/single-agent-loop-kit support-desk example, is one point that every write passes through, including writes by the claims specialist. It addresses a gap that the example's answer key expects an audit to notice: in the starting system, nothing asks before a write. When the eval runs, it allows all of these writes, because it has no customer to ask.